A developer's language-tutoring app routes lessons to several Claude models and reuses a long curriculum prompt each time. His cost spreadsheet applies one flat percentage to all reused prompt tokens, and its totals disagree with what he is charged.

The reused tokens are prompt cache reads, meaning input served from the prompt cache, and their price is a share of base input price that depends on the model:

- Claude Fable 5.2, Claude Mythos 5.2, Claude Fable 5.1 and Claude Mythos 5.1 charge 2.5%.
- Claude Opus 5.6, Claude Opus 5.5, Claude Sonnet 5.6 and Claude Sonnet 5.5 charge 5%.
- Other models charge 10%.

His spreadsheet needs one rate per model. Claude Fable 5.1, at $10 per million input tokens, reads from cache at $0.25 per million, while Claude Sonnet 5.6, at $2, reads at $0.10.